Scheduled jobs at a theater box-office assistant still fire on behalf of a playhouse that has left. Instead of hunting them down, a developer proposes closing the playhouse's workspace and letting that cut everything off instantly.

Archiving isn't an instant cutoff on Claude Platform. It does stop a linked workspace's requests, though not always at once, and it can't be reversed. The procedure for deleting the user profile of an Enterprise Frontier Safeguards (EFS) customer therefore starts elsewhere: the platform stops every request that carries the user profile ID. For this team, that means finding and disabling each scheduled job that sends the playhouse's ID. The playhouse then responds to any open Safety Cases, which must close, and files are saved or deleted. Archiving each linked workspace comes third.